A developer who already knows how Claude Platform treats a JSON response schema under zero data retention has no second set of terms to learn for validated tool arguments. In both cases caching is limited to the schema and lasts up to 24 hours from last use, with restrictions for Covered Models. The terms match because one grammar pipeline compiles both kinds of schema: those for structured outputs and those for strict tool use (`strict: true` on tools).